**Can I give Claude a tool for marking things approved?**

*My idea: Claude reads the approval in a tool result, calls a tool that saves it to my database, and the refund tool checks that database. Claude API with async tools, Python.*

That design lets the conversation write its own permission. With async tools, whose results can arrive long after the call, a forged approval in another tool's output can look real to Claude, and your tool would save it.

Only the approver or the checking system itself should fill the records that gate a risky call. Nothing Claude sends, and no text that a tool passes along, should reach them:

```python
# Your approval system fills this store. Nothing in the conversation can write to it.
approved_refunds: set[str] = set()
```

The refund function reads `approved_refunds` and refuses any refund ID that isn't in it.